Diego's MCP server fetches shipping rates from a carrier's API, and each user has a personal API key. For now he tells people to paste the key into the chat, which puts it in front of the model and the client application.

URL mode elicitation in the Model Context Protocol (MCP) fits this need. The server directs the user to an external URL, and sensitive information such as credentials or payment information is entered there. It never passes through the LLM context, the MCP client or any intermediate MCP servers, which reduces the risk of exposure through client-side logging or other attack vectors.

```json
{
  "method": "elicitation/create",
  "params": {
    "mode": "url",
    "url": "https://mcp.example.com/ui/set_api_key",
    "message": "Please provide your API key to continue."
  }
}
```

The client must have declared support for `url` mode. URL mode arrived in MCP version `2025-11-25` and may change in future revisions.